A finance manager sketches an invoice workflow: a clerk fills in a form, a supervisor approves, a rule picks the route, and a bot finishes the job on a desktop computer. Some of his staff use Windows and others use Macs. He asks whether one tool can produce all of these parts.

The listing for Automation Anywhere Code, a plugin in the Claude marketplace, names what it builds. It builds Processes, which hold forms, approvals, decisions and AI agent steps. Those Processes call API Tasks and TaskBots for Windows/macOS. The plugin also covers AI Skills, AI Agents, Document Automation and schedules.

In his sketch, the form, the approval and the routing decision belong in the Process, and the desktop work is a TaskBot that the Process calls. He can request the whole workflow in plain language or provide a design document (PDD or SDD).